HIPAA readiness, when enabled for an organization, narrows the local sessions that Anthropic's Compliance API includes: sessions on users' machines from products other than Cowork and Claude Code are left out. Zero data retention removes more, since any local session for which it is in effect is excluded. A further gap concerns on-device activity that is never sent to Anthropic, for example local files that Claude did not read, which the Compliance API does not capture.